**Restoring certifications that disappeared in Claude Data**

Existing query certifications in a Claude Team or Enterprise organization vanish if an admin clears the marketplace and plugin chosen to store them. They return when that same plugin is selected again. The marketplace and plugin choice belongs to Certified queries, the Claude Data beta setting that decides whether users may certify queries for Claude to reuse throughout the organization, and it is made at the moment the setting is turned on.